`PASS` on every line of output is the sign that the runner egress rule is working for Claude Code self-hosted runners that use the self-hosted Agent Proxy (public beta). Three events call for that confirmation: applying the rule, reopening it so that runners have direct access to the Anthropic API, and closing that access. After any of them, the tool that prints those lines, and the one to run, is the egress check script.